A developer built an agent to reformat subtitle files for a video platform. Looking through a session, she sees it searched the internet for a phrase, though she never asked for web access. Her configuration was only this:

```json
{ "type": "agent_toolset_20260401" }
```

In Claude Managed Agents, that bare entry enables all eight built-in tools, `web_fetch` and `web_search` included. Starting with the web tools off requires listing both explicitly in `configs`:

```json
{
  "type": "agent_toolset_20260401",
  "configs": [
    { "name": "web_fetch", "enabled": false },
    { "name": "web_search", "enabled": false }
  ]
}
```

The subtitle job needs only local files, so both stay disabled. For a job that does use the web, she would set `enabled: true` on just the tool it needs: `web_search` to find pages, `web_fetch` to read a URL.